**A temporary outage need not cost any reasoning**

Imagine Claude Fable 5.1 is unavailable for one turn and Claude Opus 5 answers. Claude Opus 5 cannot read the Claude Fable 5.1 thinking, yet the loss is confined to that call. When Claude Fable 5.1 comes back it reads every block again, and the blocks it produces afterward are valid; in observations covering four turns, the foreign turn did not break its chain of blocks. The condition is that the client keeps its history intact. Drops happen only inside the request, because the Claude API does not modify your `messages` array.